**Q: Honestly, dozens of sensitivity formulas sounds like a slog. Couldn't Claude just build the rest of the valuation and leave me a note to fill those in?**

The dcf-model skill in Anthropic's financial-services repository anticipates that excuse and tells Claude to reject it. It quotes the rationalization directly: "Writing 75+ formulas feels complex, so I'll leave a note for the user to complete it manually." Its answer is that the 75 formulas (3 tables of 25 cells each) are a required part of the discounted cash flow (DCF) deliverable. It also says they are straightforward to produce with a loop in Python using openpyxl, the library the skill uses for writing standalone .xlsx files. Every formula follows the same pattern, and the loop just substitutes the row and column values for each cell.